Yuki pasted the secret for her organization's callback registration into a shared team channel by mistake. She wants a new one, and her first idea is to delete the registration and build it again from scratch.

The Anthropic TypeScript SDK has a dedicated beta method that regenerates the signing secret of an organization webhook endpoint. It acts on the existing endpoint, identified by the ID in the first argument, with request parameters second:

```ts
const secret = await client.beta.organization.webhooks.regenerateSigningSecret(
  webhookEndpointID,
  { ...params },
);
```

The method name is camelCase, while the path uses underscores: POST /v1/organizations/webhooks/{webhook_endpoint_id}/regenerate_signing_secret. The call returns a `BetaOrganizationWebhookEndpointSigningSecret` rather than the `BetaOrganizationWebhookEndpoint` that `retrieve` returns, so Yuki skips the delete-and-recreate plan.